**I updated only the effort on my Managed Agents agent with `model={"id": "claude-opus-5-6", "effort": "high"}` and its US geo pin disappeared. Aren't omitted fields preserved?**

They are preserved at the top level of an update, but `model` isn't merged. In Claude Managed Agents (beta), a supplied `model` object overwrites the stored one whole, and fields missing from it are dropped. Yours had no `inference_geo`, which cleared the pin. Resend what you want kept, as in this Python SDK call:

```python
updated_agent = client.beta.agents.update(
    agent.id,
    version=agent.version,
    model={"id": "claude-opus-5-6", "effort": "high", "inference_geo": "us"},
)
```

`effort` is the sole exception: an omitted `effort` keeps its stored level as long as the model `id` stays the same.